**Q: I just became lead of an MCP working group, and I'm a Member, not a Maintainer. Can I approve our spec change and merge it once the group agrees?**

Not on your own. Under SEP-2148 (MCP Contributor Ladder, created 2026-01-15), Working Group (WG) Leads and Interest Group (IG) Facilitators in the Model Context Protocol project have authority over their group's operations, but not over spec approval. Spec changes are among the matters where Core Maintainers are required to step in.

Merging is a separate matter. A WG Lead or IG Facilitator who lacks Maintainer status works with Maintainers for merge decisions, so bring the pull request to a Maintainer. The role can still help you advance, because SEP-2148 treats experience as a WG Lead or IG Facilitator as valuable for advancement to Maintainer.